Apache 2.0 is the license that covers Anthropic's skill for estimating the chance that a registered clinical trial meets its goal. Anyone who wants to read the terms can open `LICENSE.txt`, the file that holds them. The skill concerned is clinical-trial-forecast, which is kept in the anthropics/life-sciences repository on GitHub and is run through Claude Science.